Exiting a stream-reading loop from inside a `switch` needs more than an ordinary `break`. A TypeScript handler for Claude Managed Agents (beta) sessions nests `switch (event.type)` within `for await (const event of stream)`, so a plain `break` under a terminal status ends just the switch and the iteration carries on. Naming the outer statement solves this, with a `loop:` label and `break loop`:

```typescript
const stream = await client.beta.sessions.events.stream(session.id);
loop: for await (const event of stream) {
  switch (event.type) {
    case "session.status_terminated":
      break loop; // leaves the for await
  }
}
```